SEP-2640, the MCP Skills Extension created on 2026-04-23, ties a skill's URI to its name. In `skill://<skill-path>/<file-path>`, where `<skill-path>` locates the skill directory, the final segment of `<skill-path>` MUST equal the `name` declared in the YAML frontmatter of the skill's `SKILL.md`. The rule mirrors the Agent Skills specification, which requires `name` to match the parent directory name. Its consequence is that the skill name is always recoverable from the URI alone, with no frontmatter read.